**Q: I passed three plugin folders to `reloadPlugins()` in the TypeScript Agent SDK and the call rejected. I'm guessing some of them got added, so I only need to retry the ones that failed?**

None of them were added. A rejected `reloadPlugins()` call adds no folder from `addPlugins`, so your retry has to list all three again.

As for the plugins that were already loaded, the session keeps them when the rejection comes from one of these three causes:

- an entry has a relative `path` or is malformed
- an administrator has turned on `disableSideloadFlags` in managed settings
- sandboxing is on and Claude Code couldn't rebuild the sandbox configuration

Each cause has its own error message, so read it and fix the problem before retrying. The `addPlugins` option needs Agent SDK v0.3.301 or later and Claude Code v2.1.301 or later.